*Budget is tight on our Claude Sonnet 5 computer use automation. We send 1080p now. Will going smaller wreck it, and is resolution the only thing to adjust?*

Going smaller is a reasonable move. For particularly cost-sensitive workloads, 720p and 1366×768 are lower-cost options that still deliver strong computer use performance on Claude Sonnet 5. Your current 1080p is the resolution that Anthropic's internal testing found to balance performance and cost well, so compare it with the smaller sizes on your real tasks; the ideal settings come from your own testing. Resolution isn't the only lever, either. Experimenting with the effort parameter, which trades intelligence against token spend and defaults to `high` on Claude Sonnet 5, can also help tune the model's behavior.